**What goes in place of `<claude-for-government-host>` in the Claude Code gateway URL? And is that URL a secret?**

`forceLoginGatewayUrl` is a required key in Claude Code's managed settings for Claude for Government (early access). It holds the gateway address that Claude Code's **Cloud gateway** sign-in screen connects to:

```json
"forceLoginGatewayUrl": "https://<claude-for-government-host>/gateway-api"
```

Replace the placeholder with the domain name you use to access Claude for Government. It is the same host that appears in your Claude Desktop `bootstrapUrl`. There is one exception: if your agency reaches Claude for Government on a hostname of its own, ask your Anthropic representative which address to use. As for the second question, the address contains no credentials.